**Setting the key and model for the hosted research agent**

Cheap test requests are the reason the hosting layer in the Claude Cookbook's Claude Agent SDK hosting notebook (Python, May 22, 2026) uses `claude-sonnet-4-6` by default, whereas the original research agent runs on `claude-opus-4-6`. To reproduce the original setup, set:

```
MODEL=claude-opus-4-6
```

That line belongs in the same place as your `ANTHROPIC_API_KEY`: a gitignored file copied from `hosting/.env.example` and named `hosting/.env`.